**Worked example: a session with a data file and GitHub access (Claude Managed Agents, Ruby SDK)**

A developer wants an agent to compare `data.csv` with information held in GitHub. The agent needs the file mounted in its session and needs tools from GitHub's MCP server, an external tool provider reached by URL. An `environment` and a `vault` already exist.

First comes setup, which is run once. The agent declares the server under the name `"github"` and lists an `mcp_toolset` pointing at that same name.

```ruby
agent = client.beta.agents.create(
  name: "GitHub Assistant",
  model: :"claude-opus-5-6",
  mcp_servers: [
    {type: "url", name: "github", url: "https://api.githubcopilot.com/mcp/"}
  ],
  tools: [{type: "mcp_toolset", mcp_server_name: "github"}]
)
```

Next the developer uploads the CSV as a `Pathname` and keeps the result for its `id`.

```ruby
require "pathname"

file = client.beta.files.upload(file: Pathname("data.csv"))
puts "File ID: #{file.id}"
```

Finally the session brings the pieces together.

```ruby
session = client.beta.sessions.create(
  agent: {type: "agent", id: agent.id, version: agent.version},
  environment_id: environment.id,
  async_tools: {type: "enabled"},
  vault_ids: [vault.id],
  resources: [
    {type: "file", file_id: file.id, mount_path: "/data.csv"}
  ]
)
```

`resources` mounts the upload at `/data.csv`, using the ID that `upload` returned. `vault_ids` handles authentication: the vault holds the credential for the MCP server's URL, which is why the `mcp_servers` hash contains only `type`, `name` and `url`. The agent definition stays free of MCP auth, and the session supplies it.